Extra evidence that turns up after an investigation has ended can't be delivered through the Case bucket. If a reviewer uploads another findings file to `review-responses/` at that point, Anthropic disregards it, and the upload doesn't bring the investigation back. This is how a closed Safety Case behaves in Enterprise Frontier Safeguards, which is in beta. The Safety Case is the set of messages that Anthropic asked your team to look into, and it is marked finished when `status.type` in its file reads `closed`.